**To swap a project's `team` tag, should I null it out first and set the new value later? Reports backfill anyway, right?**

They don't backfill. In the beta Admin API for Claude Enterprise project tags, sending `null` for a tag key (`None` in the Python SDK) removes that tag from the claude.ai project:

```python
import anthropic

client = anthropic.Anthropic()

client.beta.organization.apps.projects.tags.update(
    "claude_proj_01KGp4eZNug9ri4kE35RSppq",
    tags={"team": None},
)
```

Whatever usage occurs while `team` has no value stays untagged in reports, and restoring the tag afterward doesn't repair that stretch. To change a value, skip the removal and send the new one directly, for example `tags={"team": "legal"}`.